**Looking for a "personal key" checkbox in the Claude Console and not finding one. How do I make one?**

The key type comes from the **Linked account** setting, which determines who a Developer API key acts as. On the API keys page of the Claude Console, click **Create key**, name the key, and under **Linked account** choose your own name, which is marked **(you)**. The result is a personal key, and it acts as you when your code calls the Claude API.

The other entries in that list give different types: a service account produces a service account key (only organization admins can pick one), and **Not linked** produces a legacy workspace key, which isn't for new integrations. Your role also has to allow key creation.